**Auto** is a choice in Claude's **Permission mode** setting, and new conversations can start in it. In **Auto**, Claude can use a Google Drive connector tool marked **Needs approval** without asking you, unless an automated check flags the action as risky. That check can miss risky actions. Selecting **Skip all approvals** in Cowork takes the check away as well. To approve each Drive change yourself, select **Manual** instead.